Omar's company runs an MCP server for Claude Desktop, and its sign-in address lives on a different host. His gateway expects the same custom headers at both addresses. He is preparing to roll out a December 2026 update.

He has work to do first. Claude Desktop v18.35363.2 (2026-12-04), an entry that also covers 18.35363.0, changed `managedMcpServers`, the key that lists the organization's managed MCP servers. An entry's `headers` and its `headersHelper` output went only to the scheme, host and port of that entry's `url`. Omar's sign-in address on another host no longer receives them.

There are two remedies, and either belongs before computers update. He can serve the sign-in address at the same scheme, host and port as the entry's `url`, or he can exempt that address at his gateway.